Preparing a lunch talk for teammates who build a sandbox-analysis tool, an engineer wants to explain how Claude Mythos 5.2 was tested for safety and why it was deployed the way it was. She keeps searching for a report devoted to Mythos alone and finds only one with two model names in the title.

That joint report is the one she needs. Anthropic publishes a single system card, the document describing safety evaluations and deployment decisions, for Claude Fable 5.2 and Claude Mythos 5.2 together. The two are the same model, with Claude Mythos 5.2 available only to organizations verified through Anthropic's verification programs. The shared system card is at https://www.anthropic.com/document/claude-fable-5-2-mythos-5-2-system-card, and she can cite it for either model.